**Q: Zoom sent my webhook an `endpoint.url_validation` event. What goes in the reply?**

That event is Zoom's URL validation challenge. The manual RTMS WebSocket example in the Zoom plugin for Claude (anthropics/knowledge-work-plugins) answers it by computing an HMAC-SHA256 of `payload.plainToken`, keyed with the secret token that it reads from `ZOOM_SECRET_TOKEN`, and encoding the digest as hex. It returns JSON with two fields: `plainToken`, echoed from the payload, and `encryptedToken`, which holds the hash.

```javascript
if (event === 'endpoint.url_validation') {
  const hash = crypto
    .createHmac('sha256', SECRET_TOKEN)
    .update(payload.plainToken)
    .digest('hex');
  return res.json({ 
    plainToken: payload.plainToken, 
    encryptedToken: hash 
  });
}
```

The key here is the secret token, whereas RTMS handshake signatures are keyed with the client secret.